Luis, a backend developer, notices that his background sessions go through the company's sandbox script while the session he opens by typing `claude` in a terminal doesn't. He considers overwriting the installed `claude` symlink with the script.

That is the wrong fix. `CLAUDE_CODE_PROCESS_WRAPPER` (Claude Code v2.1.208 or later, ignored on Windows) applies a corporate launcher to processes that Claude Code starts from its own binary. A session that a user starts in a terminal runs however it was invoked, so the variable doesn't reach it.

To cover those sessions, Luis puts a script named `claude` in a directory that comes earlier on `PATH` and has it run the launcher with the real binary. He leaves the managed symlink untouched. The two launchers don't stack for the background service and its sessions, because those processes start without a `PATH` lookup and never meet the `claude` script.